A backend developer already has one endpoint that receives notifications from Zoom, and now needs to pick out the call-quality ones and forward their numbers to the team's charts. The QSS monitoring use case in the partner-built Zoom plugin for Claude has an example JavaScript handler for Zoom QSS (Quality of Service Subscription) events:

```javascript
app.post('/webhook', (req, res) => {
  const { event, payload } = req.body;

  if (event.startsWith('qss.')) {
    const { meeting_id, participant_id, metrics } = payload;

    dashboard.ingest({
      meetingId: meeting_id,
      participantId: participant_id,
      bitrate: metrics.bitrate,
      latency: metrics.latency,
      jitter: metrics.jitter,
      packetLoss: metrics.packet_loss
    });
  }

  res.status(200).send();
});
```

The route reads `event` and `payload` from `req.body`, and `event.startsWith('qss.')` filters for QSS events. From the payload it takes `meeting_id`, `participant_id` and `metrics`, then sends bitrate, latency, jitter and packet loss to the monitoring dashboard. The `res.status(200).send()` call sits outside the `if` block, so other events also get a 200 response.